Picture a bucket that breaks in the morning while your application's requests still succeed that afternoon. Under the Enterprise Frontier Safeguards beta, that doesn't mean the problem is harmless. When the bucket holding Sealed Safety Data (encrypted prompts, responses, and model reasoning) can't be written to, the workspace keeps serving requests for at most 24 hours, and after that Anthropic might refuse them. This window is called the grace period, and it's the same on Google Cloud Storage and Amazon S3.